The actual connection from a Python application to a Model Context Protocol (MCP) server is provided by the MCP Python SDK and is called the Client Session. To make that session more convenient to work with, a developer can author a class around it. In the Claude Academy course "Introduction to Model Context Protocol", this custom class is named the MCP Client, and the class and the session together make up the client in `mcp_client.py`.